**`Tunnel not found`: compare IDs first**

`Tunnel not found` is the 404 message that sends you to the tunnel's page in claude.ai during Claude Enterprise MCP tunnel setup. Compare the ID there with the one in your install. Differing IDs mean that yours needs correcting. Matching IDs mean that the setup token belongs to another tunnel, so run setup with a new token. For a 404 with any other message, use images that passed release verification, and check that any forward proxy passes the `anthropic-beta` header.